**My call to list batches came back as a 400. How do I work out what went wrong?**

Look in the response body at `error.details.error_code`. The List Message Batches endpoint of the Claude API (`GET /v1/messages/batches`, documented in the beta API reference) lists two specific codes for that field: `claude_code_key_creator_not_member` and `organization_on_hold`. Both arrive with HTTP status 400, so the status alone cannot tell you which one occurred, and your error handler has to read the code from the body. These two are not the complete set of possible failures. Any Claude API method, this one included, can also return the general HTTP errors, so keep a fallback branch for responses that carry neither code.